**Sizing a database column for Skill identifiers**

Amara is the database administrator at a property-management company. A colleague proposed a fixed-width column and a strict pattern check for the reference strings that Claude returns after each upload of lease-summary instructions, copying the shape of one sample value.

Those strings are Skill IDs. When the Claude API creates a Skill from uploaded files through `POST /v1/skills`, the Skill object it returns carries an `id`, the Skill's unique identifier, such as `skill_01JAbcdefghijklmnopqrstuvw`. The format and length of these IDs may change over time. A column or regular expression built around today's sample could therefore reject a valid ID later. Amara stores the value as variable-length text, drops the pattern check and uses the column as her key, since the `display_name` label on the same object is not unique.